**Project-only or everywhere: where command files load from in the Agent SDK**

Skills in the Claude Agent SDK can belong to one project (`.claude/skills/`) or to you personally across all projects (`~/.claude/skills/`). The older flat Markdown files that define commands follow that identical split. For the project scope the SDK reads `.claude/commands/`, and for the personal scope it reads `~/.claude/commands/`. Files in these two folders are known as custom command files.